**The Asana plugin instructions for Claude Code have me register `http://localhost:8080/callback` as the redirect URL. I assume that's a placeholder and I should swap in a real domain?**

It isn't a placeholder, so keep it as it is. `http://localhost:8080/callback` is Claude Code's local OAuth callback, and it uses `localhost` by design. Claude Code runs on your own machine and catches the authorization code on a local listener there. The one thing to keep aligned is the port. It must match the `--callback-port` value that you pass to `claude mcp add` when adding Asana's V2 MCP server, so a redirect URL on port 8080 goes with `--callback-port 8080`.